# Claude Science After the Move into Claude: What Gets Measured

Claude Science began as a standalone desktop app. That app has closed, and Claude Science has moved into Claude, where it is now available to turn on. Anyone who worked in the desktop app can bring that work over by adding it to Claude at claude.ai/move-claude-science.

While the standalone app existed, it used the same seat as the rest of claude.ai, and its usage was counted in the same way as usage of Claude Code and Cowork.

Administrators have two places to follow Claude Science adoption and usage. The first is Analytics, which opens from the user menu. The second is the Claude Enterprise Admin API, which is limited to Enterprise plans.

The move affects how those numbers should be read, because they can reflect two kinds of activity: work in the standalone app, and use of the Claude Science plugin in Claude. The two do not feed every metric equally. Plugin use adds to three counts:

- active members
- sessions
- skills

Other counts, with messages as an example, cover only the standalone app. When a researcher uses the plugin in Claude, that activity raises the organization's active member, session and skill figures, and it leaves the Claude Science message figure unchanged. An administrator comparing adoption before and after the move therefore has three counts that include plugin activity, while a message count describes the desktop app alone.